**Q: I've seen the TypeScript way to disable Claude Code's git instructions and commit trailer, with `settings` as an object. What does that look like in the Python Agent SDK?**

In Python you hand `settings` to `ClaudeAgentOptions` as a JSON string, so the boolean is lowercase `false`. Your own commit rules go in `append` on the `claude_code` preset:

```python
import asyncio
from claude_agent_sdk import query, ClaudeAgentOptions


async def main():
    async for message in query(
        prompt="Commit the staged changes for ticket PROJ-142",
        options=ClaudeAgentOptions(
            system_prompt={
                "type": "preset",
                "preset": "claude_code",
                "append": "Write commit messages as: <ticket id>: <summary>. Add no trailers.",
            },
            settings='{"includeGitInstructions": false, "attribution": {"commit": "", "pr": ""}}',
            allowed_tools=["Bash(git commit *)"],
        ),
    ):
        print(message)


asyncio.run(main())
```

The first key drops the built-in commit and pull request instructions. The empty `attribution` strings remove the `Co-Authored-By` trailer and the pull request footer.